**Q: I've built a few interfaces, and I'd expect reflection questions to sit in a callout box under a heading so people notice them. Is that how discernment-nudge formats them?**

No, it specifies the opposite. The discernment-nudge skill in Anthropic's anthropics/skills GitHub repository makes the nudge, its closing set of two or three follow-up questions, plain text only. It rules out blockquotes, headings, extra framing, HTML and emoji. What remains is the lead-in line "A few things worth a second look:" and the questions as plain bullets. The skill's stated reason is that the nudge "should read as a light suggestion, not a boxed warning."